Managing resources on Claude Models on Google Cloud (Anthropic managed) through the Anthropic Terraform provider takes your cloud credentials, a project ID in `google_cloud_project`, and an existing workspace's `wrkspc_...` ID in `workspace_id`. The location, `google_cloud_location`, can be left out and then falls back to `global`. Claude Platform on AWS likewise runs on cloud credentials and an existing `workspace_id`, but asks for `aws_region` and `aws_account_id`. These setups correspond to `platform = "google_cloud"` and `platform = "aws"`.

```terraform
provider "anthropic" {
  platform             = "google_cloud"
  google_cloud_project = "my-project"
  workspace_id         = "wrkspc_01..."
}
```